**Single-flag capability objects in `anthropic_models`**

`async_tools`, `batch`, `citations`, `code_execution`, `image_input` and `pdf_input` are nested objects under `items.capabilities` in the `anthropic_models` data source of the Anthropic Terraform provider (`anthropics/anthropic`). The data source returns a list of models in `items`, and `capabilities` maps capability names to their support details. Each of these six objects holds exactly one attribute, a read-only Boolean named `supported`, which says whether the model supports that capability.

```
items.capabilities.async_tools.supported
items.capabilities.batch.supported
items.capabilities.citations.supported
items.capabilities.code_execution.supported
items.capabilities.image_input.supported
items.capabilities.pdf_input.supported
```